`disabledBuiltinTools`, `coworkEgressAllowedHosts`, and Claude Desktop's own `managedMcpServers` can each be set in the `desktop` block of a Claude apps gateway policy, the block that holds Claude Desktop settings directly. All three require Claude Code v2.1.232 or later on the gateway server. Note the shape of the last one: Claude Desktop's `managedMcpServers` takes an array value rather than an object.